**Which model changed things for Niklas Gustavsson's own coding?**

Opus 4.5, by his account. Gustavsson, Spotify's Chief Architect and VP of Engineering, said in an Office Hours interview with Boris Cherny that it was probably the real breakthrough moment for his personal coding, and he placed it "back in November/December." In his words, "It went from being this smart autocomplete to something that I could actually throw real problems at." He added that with Opus 4.5 he didn't have to do all that much prompt engineering, the careful crafting of instructions. He told it roughly what he wanted, and it did what he called "a pretty damn good job."